"Implemented" was the label that a recipe-sharing site's developer printed beside every Claude security item with a passing grade. Then an administrator pointed at one of them and said that the team had decided against turning it on.

The grade was correct and the label was not. Security posture, the claude.ai page that rates settings against Anthropic's recommended controls, lets a person record an attestation of Accepted risk (`accepted_risk`): the control is not in place, and the organization accepts the risk. While that attestation is in effect, an automatic or manual control counts as `passed`.

A `passed` value in the Compliance API's `rating` field therefore does not prove that a control is implemented. The developer should label it "Passed" and use Security posture events in the Activity Feed to show who accepted which risk, when, and until when.